Before a nightly job turns hundreds of customer survey responses into themes, the analytics lead at a gym chain wants the log to show roughly what the input will cost in dollars. The job is a TypeScript script calling `claude-opus-5-6`.

Two steps in the Claude API SDK produce the figure. First, `client.messages.countTokens` returns `input_tokens` for the request. Second, that count is multiplied by the model's per-token input price. For `claude-opus-5-6`, at $4 per 1M input tokens, the price of one token is 0.000004 dollars.

```typescript
const countResponse = await client.messages.countTokens({
  model: "claude-opus-5-6",
  messages: messages,
  system: system,
});

const estimatedInputCost = countResponse.input_tokens * 0.000004; // $4/1M tokens
console.log(`Estimated input cost: $${estimatedInputCost.toFixed(4)}`);
```

A count of 50,000 tokens prints `$0.2000`, since `toFixed(4)` keeps four decimal places. The estimate covers input only, and a different model needs its own input price as the multiplier.